**Q: I'm new to this. When Claude "searches" for a tool, is that my code doing the searching? And if I wanted my own lookup logic, am I allowed?**

With the built-in tool search tool on Claude Platform, your code doesn't perform the search. It's a server-side tool, which means Anthropic runs it: a supported model (Claude 4.5 or later) issues a query, and the API searches the tool definitions you sent and loads the matches. Your application's part is running whichever discovered tool the model then calls.

Writing your own lookup is also an option. Developers can implement a custom client-side tool search, where the search logic lives in their application in place of Anthropic's server-side version.